**Ten classic scopes for working with Zoom Docs files**

Ten classic OAuth scopes govern access to Zoom Docs. Two handle deletion (`docs:delete`, `docs:delete:admin`), one reads basic file info (`docs:read:admin`) and one edits it (`docs:write:admin`). File uploads take `docs_file_uploads:write` or `docs_file_uploads:write:admin`. The remaining four concern imports: `docs_import:read`, `docs_import:read:admin`, `docs_import:write` and `docs_import:write:admin`. All ten appear under Docs in the Zoom plugin's classic scopes reference, which the `anthropics/knowledge-work-plugins` repository keeps at `partner-built/zoom-plugin/skills/oauth/references/classic-scopes.md`.